Ultrareview, the cloud review in Claude Code that `/code-review ultra` launches, can't be run under three organization configurations:

* Your organization has enabled Zero Data Retention.
* Your organization has the HIPAA configuration applied to Claude Code and Cowork.
* Your organization uses customer-managed encryption keys (CMEK).

Any one of them is enough to rule it out. To review your changes locally, in your own session, run `/code-review`.